A game studio keeps two Claude Console organizations, one for dialogue tooling and one for build automation. After an admin accepted new terms for the dialogue organization, the build team noticed that activity recording had started on their side too.

This is expected with Enterprise Frontier Safeguards (EFS), in beta on Claude Platform. Accepting the EFS terms turns on the Compliance API, which begins recording activity. It switches on for the accepting organization and for every other eligible organization linked to the same profile in the Verification Portal at portal.anthropic.com. Timing doesn't keep an organization out: one that gets linked to the profile after acceptance can receive the Compliance API as well. Before accepting, and before linking more organizations later, the studio's admin should check which organizations the profile includes.